Deploying Model Context Protocol (MCP) servers raises challenges when client environments differ from one another, and enterprises also have to consider configuration patterns for multiple tenants and practices for rolling out at enterprise scale. Practitioners discuss all three in the MCP Enterprise Interest Group (Enterprise IG), where the topic carries the name Configuration Portability and Deployment.